A terminal utility for remote teams lets people type a meeting in one line. Its author has started writing date arithmetic to turn "30 minutes at 10am" into a start and finish time.

Claude's tool use can take over that conversion. Ring 1 of the Claude Platform tutorial "Build a tool-using agent" gives `claude-opus-5-6` a `create_calendar_event` tool whose `start` and `end` are `date-time` strings, then sends through the Python SDK: "Schedule a 30-minute sync with alice@example.com and bob@example.com on Monday, March 30, 2026 at 10am." The expected `input` of the `tool_use` block, which holds Claude's arguments, is:

```text
{'title': 'Sync', 'start': '2026-03-30T10:00:00', 'end': '2026-03-30T10:30:00', 'attendees': ['alice@example.com', 'bob@example.com']}
```

In this expected output, the model derives the end time from the stated duration, supplies the title `'Sync'`, and places both addresses in the `attendees` array.